`model_drops=N`, `model_drop_turns` and `model_switch=A->B` are output fields of the preserved-thinking migration tools for the Claude API. The probe prints `model_drops=N` for each turn and `model_drop_turns` for each conversation. Both count `thinking` blocks or turns lost because the routed model could not read the blocks, and both stay apart from the prefix-break count. The diff script `prefix_diff.py` prints `model_switch=A->B` on the pair of requests where the `model` field changed. It never prints the model change itself as a MISMATCH.